**Q: I was going to use `created_at` on a project tag value as the time it was added to the key's list. Is that what it means?**

Not always. In the `BetaProjectTagValue` object, which the Claude Admin API's Add Project Tag Value endpoint returns, `created_at` is the RFC 3339 datetime at which the tag key first had that value. The first appearance counts whether the value was added to the list or set on a project. If a project carried the value before it was listed, `created_at` reflects that earlier moment, so don't read it strictly as a listing time. The Admin API for project tags is in beta for eligible Claude Enterprise organizations.